An infrastructure engineer, Amara, mounts her environment secret as a file and puts the file's path in `SELF_HOSTED_RUNNER_ENVIRONMENT_SECRET`. That is a mistake for a Claude Code self-hosted runner (public beta on Team and Enterprise plans), because this variable carries the secret value itself, never a path.

To pass a file, she uses the required setting's flag form:

```bash
claude self-hosted-runner --environment-secret-file /run/secrets/env-secret
```

The file contains the environment secret. For runners spawned by the orchestrator, the optional process that starts runners as sessions queue, it contains the single-use work-order JWT.

Amara's older scripts use `--pool-secret-file` and `SELF_HOSTED_RUNNER_POOL_SECRET`. Both still work and print a deprecation notice to stderr. She should keep those names on any preview-program runner build older than 2.1.216, which recognizes only the older spellings.